In a legal-research assistant, one instruction is meant for a single moment: "pause and tell the paralegal where you are." The developer put it in the system prompt, where it stays in force for the whole conversation, and now wants something that expires by itself.

On the Claude API, a turn-scoped system message does this. It gives Claude an instruction that lasts only until the next user message. It is an ordinary entry in `messages` with the role `system` and a `clear_at` field. In Python:

```python
REMINDER = (
    "The user hasn't heard from you in a while: "
    "say in a few words what you're doing, then continue."
)
messages.append(
    {"role": "system", "content": REMINDER, "clear_at": "next_user_message"}
)
```

The request goes through `client.beta.messages.create`, with `mid-conversation-system-clear-at-2026-08-21` in the `betas` list. The entry stays in `messages` afterward, which keeps the prompt cache matching.